To register a public CA certificate for an existing MCP tunnel integration from a shell, put the PEM text in a JSON string with `\n` for its line breaks and post it with curl. The angle-bracket text below stands in for the certificate.

```bash
curl https://api.anthropic.com/v1/organizations/tunnels/$TUNNEL_ID/certificates \
    -H 'Content-Type: application/json' \
    -H 'anthropic-version: 2026-10-21' \
    -H 'anthropic-beta: mcp-tunnels-2026-05-19' \
    -H "Authorization: Bearer $ANTHROPIC_API_KEY" \
    -d '{"ca_certificate_pem": "<PEM certificate with \n line breaks>"}'
```

This request reaches the Claude Admin API's Create Tunnel Certificate endpoint, which is in beta, superseded by `/v1/tunnels` and set for removal after a migration window.